Accidental organization-wide changes were the risk that a Claude Tag update addressed on September 11, 2026, in the Claude Code 2.1.269 release. An admin working with a GitHub installation in Claude Tag's admin settings was from then on shown a dialog asking for confirmation first. The two actions that triggered it were Connect all and Disconnect.